**Wildcards and internal names under the unified HIPAA configuration**

An entry like `*.example.com` does nothing for Claude Code cloud sessions when an Owner adds it under **Allow network egress** in an organization with the unified HIPAA configuration applied. Internal names, for instance ones ending in `.local` or `.internal`, are passed over too. What works is an exact host name, written like `registry.example.com`, with a separate entry for each host in the **Additional allowed domains** row.